`/world-map` is one of the slash commands that oasis-b includes in Living World Kit Lite for RPG Maker, a plugin listed in the Claude marketplace. The command draws every map of the RPG Maker game together with how those maps connect to each other, and it presents the result as a diagram.